"Student's assessment" is the part of an internal status summary where a clinic student tells the supervising professor how the case is going, including strengths, concerns and strategic questions. The `status` skill of Anthropic's legal-clinic plugin, in the claude-for-legal repository, states that it does not replace this part. The assessment is the student's own thinking, and the skill says its draft can scaffold it but can't write it.